A couple of hours every morning went to routing and qualifying leads and then writing emails in Japanese or English, and the CRM was often updated a day or more late. That was the routine, before he built agents, of Shahboz Ibragimov, a business development representative for Anthropic in Japan. In his October 2026 article on Claude Managed Agents he wrote: "Now my agents prepare most of that before my day starts, and I review it."